The outreach-composer skill in Anthropic's Small Business plugin lists four fastest checks from its slop test, a review for copy that reads as machine-written. If the owner would not say a sentence out loud, rewrite it. If the message could go to any other company with two words changed, it is not personalized. If it opens with a compliment about the prospect's business, delete the compliment, since everyone does this and everyone recognizes it. If it contains a phrase the owner has never used, cut the phrase.